The Antwork plugin for Claude adds a set of social-media skills along with 5 audit agents, as its marketplace listing describes. The skills cover content calendars, repurposing one piece across platforms, campaigns, post ideas, variations on what went viral, brand voice, analytics and audits.